# Comparing Three Capability Objects in the Claude Models API

The Claude Models API defines `ModelCapabilities` as the object for model capability information. Single yes-or-no answers use `CapabilitySupport`, whose only field is `supported: boolean`, telling whether the model supports the capability. Three of the API's more detailed objects combine a `supported` boolean of their own with several `CapabilitySupport` fields.

| Object | Subject | Fields besides `supported` | Fields that can be null |
|---|---|---|---|
| `ContextManagementCapability` | Context management strategies | `clear_thinking_20251015`, `clear_tool_uses_20250919`, `compact_20260112` | All three |
| `EffortCapability` | Effort (reasoning_effort) levels | `low`, `medium`, `high`, `xhigh`, `max` | `xhigh` only |
| `ServerToolsCapability` | Web search and code execution tools | `code_execution`, `web_search` | Neither |

Nullability is one difference among them. Any strategy field in `ContextManagementCapability` may hold null in place of a `CapabilitySupport` object. `EffortCapability` allows null for a single one of its five levels, `xhigh`, while `low`, `medium`, `high` and `max` are typed as `CapabilitySupport` objects. Both entries in `ServerToolsCapability` are likewise typed as `CapabilitySupport` with no null alternative.

The meaning of a true value is another difference. A context management field says whether the named strategy is supported, and an effort field says whether the model supports the named level. The server tool entries carry a condition about versions. There is one entry per tool, and `web_search` or `code_execution` is true when the model supports at least one version of that tool, which is not necessarily every version.